**Measured tokens instead of guessed ones**

Dividing a prompt's length by some constant is a tempting shortcut for counting tokens in an eval. The result is off by enough to flip which variant looks cheaper. Real counts are available without guessing: for every row, the runner should record how many input, output, cache-read and cache-write tokens were consumed, exactly as the Claude API reports them. Those values come from the response's `usage` block.